Responsibility for executing a call that Claude makes lands on one of two parties in the Claude API. Sometimes the developer's own application does the work and sends the output back. Other times Anthropic does it, on Anthropic's infrastructure. What decides between them is the kind of tool involved: tools run by the application are called client tools, and tools run by Anthropic are called server tools.